The night before a reading is due, a 1L wants to start briefing cases right away and has no patience for a long questionnaire. The quick start path of the law-student plugin (Anthropic's claude-for-legal repository) fits this. Its cold-start-interview skill tells Claude to ask only the basics: who he is, what he is studying, and his bar jurisdiction if applicable. Claude then writes the config with `[DEFAULT]` markers on everything else.

The closing message the skill prescribes says he can start using the commands now, and continues: "I've used sensible defaults for case-brief format, flashcard style, and outlining conventions. When a skill's output feels off, that's usually a default you should tune — it'll tell you which." If his case briefs later come out in a shape he dislikes, the case-brief format default is the likely thing to adjust.